**Blocking new sessions on an agent is a one-way step**

Before shutting an agent off from new work in the Claude Managed Agents beta, confirm that nothing still needs to start sessions from it, because there is no way to reverse the change. Afterward the agent's configuration is read-only and no new session can point to it. A session that was in progress carries on running. The operation with these effects is Archive.